Knowing ahead of time which model prices a refused-and-retried Claude API request might incur requires knowing which models can run it. A developer using server-side fallback (beta) gets that predictability by choosing the fallback models personally, and in exchange takes on the job of updating the choice over time. The way to do it is to name the models in a list in `fallbacks`.